`zip -r financial_skill.zip financial_skill/` packages a custom Agent Skill for upload to Claude Platform. The Skill is a directory made of `SKILL.md` and whatever scripts or resources support it. This command keeps `financial_skill/` as the single enclosing folder, with `SKILL.md` at its top, which is one of two permitted layouts. The other puts `SKILL.md` directly at the root of the upload.

```bash
zip -r financial_skill.zip financial_skill/
```